Suppose you have only a plain-language description of a presentation and need a complete deck structure, or you have a client or corporate template and need new slides built on it. Both jobs, starting from scratch and starting from an existing template, are handled by the same PowerPoint add-in. It is Claude for PowerPoint, generally available to Pro, Max, Team, and Enterprise plans.